A team lead at a design agency wants a chat message whenever a client call begins on Zoom, showing the call's title, who is hosting and when it started. Her colleague building the alert can't find those details at the top of the notification.

They sit two levels down. In the webhooks reference of the Zoom plugin, a partner-built Claude plugin in anthropics/knowledge-work-plugins, the `payload` of a Zoom webhook event contains `account_id` and an `object`. In the reference's sample `meeting.started` event, the `payload` looks like this:

```json
{
  "account_id": "account_id",
  "object": {
    "id": "meeting_id",
    "topic": "Meeting Topic",
    "host_id": "host_user_id",
    "start_time": "2024-01-15T10:00:00Z"
  }
}
```

The colleague opens `payload`, then `object`, and takes `topic` for the title, `host_id` for the host's user ID, `start_time` for the start and `id` for the meeting. Those four fields come from the `meeting.started` sample specifically.